# Code review: replacing the policy on an AWS KMS key used for CMEK

**Change:** a new key policy for an AWS KMS key that serves as the customer-managed encryption key (CMEK) for Claude Platform workspaces. The key already protects data. The draft writes the organization ID with its `org_` prefix and moves the access for Anthropic's role from the key policy to IAM.

**Comment 1: organization ID.** The `org_uuid` condition must list your Anthropic organization ID as the UUID alone. Drop the `org_` prefix, or verification will fail.

**Comment 2: workspaces.** If the policy has a `compartment_uuid` condition, it has to list the compartment ID (the identifier that stands for a workspace in the policy) of each workspace the key is attached to.

**Comment 3: where access is granted.** Anthropic's role needs its access in the key policy itself. Granting it through IAM instead fails verification.

**Comment 4: existing data.** Add this statement so Anthropic can still decrypt what the key already protects:

```json
{
  "Sid": "AllowAnthropicCMEKDecryptExistingData",
  "Effect": "Allow",
  "Principal": {
    "AWS": "arn:aws:iam::915198916910:role/anthropic-cmek-client-us"
  },
  "Action": "kms:Decrypt",
  "Resource": "*",
  "Condition": {
    "StringEquals": {
      "kms:EncryptionContext:anthropic:compartment_uuid": ["<COMPARTMENT_UUID>"]
    }
  }
}
```

This list is broader than the one in comment 2. It covers every workspace the key is attached to now and every workspace it was attached to before.

**Comment 5: confirm the result.** After applying the change, print the policy that the key holds and check the points above against it:

```bash
aws kms get-key-policy \
  --region <REGION> \
  --key-id <KEY_ARN> \
  --policy-name default
```